Two apps installed on the same Zoom account do not get separate API quotas, and neither do two users: rate limits are per-account and shared by all of them. That rule opens "Rate Limiting Strategy", a concept page that lists the limits for each plan and category and then covers ways to handle them in production. The page belongs to the `rest-api` skill of the Zoom plugin for Claude, found under `partner-built/zoom-plugin` in the GitHub repository anthropics/knowledge-work-plugins.